**Our Claude eval score dropped after a prompt change. I can't tell whether the model is answering worse or just declining more often. How should the harness have recorded this?**

It should record refusals under their own metric. A refusal is a graded outcome: the model produced a response, so it doesn't belong with errors such as timeouts or serving failures. It also shouldn't be folded into the ordinary wrong answers. With a dedicated refusal metric you get two separate counts, zeros where the model declined and zeros where it tried and lacked the capability, and they are never summed. Comparing both counts before and after your prompt change shows which one moved.